Thinking off is the Claude Messages API state in which a model such as Claude Haiku 5.5, sent `thinking.type` of `"disabled"`, starts its answer or first tool call with no reasoning beforehand. That speed has a quality cost for tool use. With no thinking, the model can skip a tool call that the task needs, or write the call out as plain text instead. When the goal is faster or cheaper responses, lower effort is the better first step, because Claude can still think about the rare hard request.